**Which secrets pass through a decrypting gateway?**

During a design review at a solar panel installer, someone asks what the office gateway can see once the MCP tunnel for Claude Enterprise runs through it. The gateway is a forward proxy that decrypts HTTPS traffic.

A forward proxy that intercepts TLS can read any setup token, the tunnel token that the setup component's requests carry. Whoever holds a setup token can add a certificate authority (CA) to the tunnel or revoke one. If the proxy inspects all connections, including the tunnel client's, it can read two more things: the connect token and the tunnel hostnames.

The combination matters most. A holder of both tokens can impersonate `mcp-proxy`, the stack's own proxy. The reviewers therefore add a required step to their runbook: revoke the setup token after setup. They also note that exempting the tunnel client from inspection hides the connect token.